**Decision guide: connecting Claude to Reco with OAuth or an API key**

Reco's MCP server lets Claude answer plain-language questions about live security data, such as discovered agents, OAuth grants, identities, posture issues and threat alerts. Setting it up involves choosing between two kinds of credential.

*Should Claude's access match the permissions you already have in Reco?* Connect via OAuth. This method mirrors your existing Reco permissions.

*Is the connection for an automated workflow?* Use a scoped API key, which is the option Reco provides for that purpose.

*Does either method open up more data than the credential normally allows?* Reco's marketplace listing says it does not. Whichever route is chosen, the listing states that access never goes beyond what that credential is already authorized to see.

*Is the connector limited to looking things up?* No. Besides running queries, Claude can take action through Reco's MCP server, for example by updating a role or adding comments. That ability is relevant when deciding which credential to connect.

*What ready-made tasks come with it?* The Reco connector includes four guided workflows:

1. Resolving an identity across systems.
2. Investigating recent activity.
3. Running a compliance gap analysis.
4. Surfacing your highest-severity open issues.